**Q: I assume Fast mode for Claude Fable 5.2 swaps in a smaller model behind the scenes, and that's how it gets the speed. Am I trading away answer quality?**

According to Anthropic, no. Fast mode does not replace Claude Fable 5.2 with a different model. Anthropic's November 9, 2026 announcement put it this way: "It's the same model with a faster setup, so quality doesn't change." The speed gain, which reaches up to 2.5 times the output speed, is attributed to that faster setup. On Anthropic's account, then, you are still getting Claude Fable 5.2 at the same quality. Fast mode has its own listed price of $16 per million input tokens and $80 per million output tokens.